**Hosts for a `gcp_access_token` entry**

A `gcp_access_token` entry in the secrets file of Claude Code's self-hosted Agent Proxy adds a Google Cloud access token to sessions' requests. List only Google's API hosts in its `allowed_hosts`, because the proxy refuses calls to other hosts. A Private Service Connect endpoint under a DNS name of your own isn't a Google API host.

```yaml
gcp-access:
  identity: gcp_access_token
  allowed_hosts: [storage.googleapis.com, bigquery.googleapis.com]
  scopes: [https://www.googleapis.com/auth/cloud-platform]
```